A tester at a fitness-class startup watches the Windows app's memory creep upward as participants' videos are shown and hidden over a long session. She asks the developers whether the code that stops showing someone's video is really letting go of everything.

The Zoom plugin guide's review of the Zoom Video SDK C++/CLI wrapper, in Anthropic's knowledge-work-plugins repository, flags two medium-severity issues with handlers, the native objects created to receive video. One is a call to `unSubscribe(nullptr)`; the guide recommends passing the actual delegate that was used for the subscription. The other is a `RemoteVideoHandler` memory leak, which the guide fixes by storing the handler and deleting it in `UnsubscribeFromUserVideo`. Keeping the handler addresses both, because the stored pointer can be passed and then freed:

```cpp
videoPipe->unSubscribe(handler);  // Pass actual handler
delete handler;
```